A principal investigator keeps getting the same message from members of his genomics group: where do we go to bring our old saved work over from the closed desktop app? One postdoc has begun retyping results by hand from screenshots.

There is a dedicated address for this. Saved work from the Claude Science desktop app is added to Claude at [claude.ai/move-claude-science](https://claude.ai/move-claude-science). The investigator can send that link to the whole group.

The step is needed because Claude Science is now in Claude and saved work doesn't move automatically, although it won't be deleted. Access to the standalone desktop app ended on December 16, 2026 for Pro, Max, Ultra and Team plans, and on January 8, 2027 for Enterprise plans.